Staying within one major version of the Anthropic Ruby SDK keeps an application on one Claude API version, namely the one that was current at that major version's release. The move to a new API version happens with an upgrade to a new major version. A developer who wants Ruby requests to use `2026-10-21` should look to the first release of the `anthropic` gem that uses it, which is 2.0.0.